**`skipApprovalsEnabled`**

`skipApprovalsEnabled` is a configuration key in Claude Desktop on third-party (3P). When an administrator sets it to `true`, users on version 20.3155.0 or later can choose **Skip all approvals** under **Permissions** as they create or edit a scheduled task, a prompt saved with a schedule, in the Claude tab. The task's scheduled runs then act without most approvals. This is also the case when nobody is at the device, so those steps happen without a person reviewing them first.